**Our team applies everything through kustomize overlays and never runs `helm install`. Can we still use the MCP Tunnels chart?**

Yes. Render the manifests with `helm template` and apply them through kustomize or `kubectl apply`, with the chart in external mode:

```yaml
setup:
  enabled: false
```

External mode leaves provisioning to you. Create the tunnel separately through the Tunnels API, then store the credentials in Kubernetes Secrets that you create in advance. The chart finds them through two values, `external.tunnelTokenSecretName` and `external.serverCertSecretName`. If you issue your own certificates instead of using the setup binary, they have to meet the MCP Tunnels certificate requirements. MCP Tunnels is in private beta.